**Store installs and the deletion block in Claude for Outlook**

A copy of Claude for Outlook installed from the store does not inherit a deletion block written into an organization's manifest, since the block covers only the add-in installed from the edited file. Administrators should therefore take down any store deployment and switch off store installs for users. The edited file goes up through the Microsoft 365 Admin Center, with a higher number in `<Version>` when it replaces an earlier deployment of that manifest. These are the deployment steps for disabling `mail.delete`.